# Lab exercise: find and promote an unserved plugin version

**Setting.** You administer plugins for a Claude Enterprise organization with the Plugins API (Claude Enterprise only) and the Python SDK. Your Enterprise Admin API key has `read:plugins`. An upload to an unpinned, organization-owned plugin succeeded, but you did not keep the returned ID.

**Task 1. Print the history next to the served version.**

```python
import anthropic

client = anthropic.Anthropic()
plugin_id = "plugin_01Hq3vX8kZcN2mB7pR4tY9wL"

plugin = client.organization.plugins.retrieve(plugin_id)
print(f"served_version_id: {plugin.served_version_id}")

versions = client.organization.plugins.versions.list(plugin_id, limit=50)
for version in versions:
    print(f"{version.id}: {version.manifest_version}")
```

*Does `limit=50` stop the loop at 50 versions?* No. The iterator pulls additional pages by itself. Valid `limit` values run from 1 to 1,000.

**Task 2. Identify the newest version.** It is the first one printed. `GET /v1/organizations/plugins/{plugin_id}/versions` orders by `created_at` descending, which puts the `latest_version_id` version on top.

**Task 3. Explain why your upload's ID differs from `served_version_id`.** The version is stored but not served. This is rare for an unpinned plugin, and it can happen while a version saved in claude.ai waits for its content scan.

**Task 4. Decide whether to promote it.** With `write:plugins`, you can set `served_version_id` to the new version's ID. That request also pins the plugin, so later uploads are no longer served automatically, and the pin cannot be undone.

**Task 5. Predict two lookup errors** for `GET /v1/organizations/plugins/{plugin_id}/versions/{version}`. Passing `newest` yields `400`, since it has no `pluginver_` prefix and is not the literal `latest`, which this endpoint accepts. Passing a `pluginver_` ID from another plugin yields `404`.